**Q: All these bracketed labels on the citations look cluttered. How does marketing-claims-review label authorities it pulled from a tool or from my files, and why keep the labels?**

In the marketing-claims-review skill of Anthropic's claude-for-legal product-legal plugin, a citation retrieved by a tool keeps its source tag: `[Westlaw]`, `[CourtListener]`, `[FTC site]`, `[NAD]`, `[platform policy]` or the MCP tool name. Citations from web search remain `[web search — verify]`, and those you supply from substantiation files remain `[user provided]`. The skill tells Claude never to strip or collapse these tags. Its reason is that tiering citations surfaces the real verification work, and "a reader who verifies everything verifies nothing."